An admin adds a skill or edits a custom instruction, and Claude in an ongoing Slack thread behaves as if nothing happened. In Claude Tag this is expected, because running threads aren't told about admin changes made after they started. The same holds for new plugins, repository grants, and connections, although a connector added later can still be used there if someone names the service. The dependable way to see an update is to open a new thread, since it begins with whatever configuration the scope (the level holding identity and access) has at that moment.